**I was going to poll the security posture endpoint and diff the responses to catch attestation edits. Is there a better way?**

The Compliance API's Activity Feed is the closer fit. From November 5, 2026, it recorded changes to attestations on the **Security posture** page in claude.ai **Organization settings**, so those edits were logged without any comparison on your side.

The endpoint you planned to poll had another job. `GET /v1/compliance/organizations/{organization_id}/security_posture` returned an organization's current Security posture results. Use it for the present state, and read the Activity Feed for attestation changes. Both pieces launched together as the Compliance API's Security posture data, in beta and for Claude Enterprise organizations.